A watchdog script at an auction house nudges any stalled cataloguing job with a message, then with a stop signal. One job, which had a spending limit, ignores both.

That Claude Managed Agents session emitted `session.status_idle` with `stop_reason.type` `budget_reached`: it hit its spend cap and paused. The state is not terminal, but no event can resume it. A `user.interrupt` sent during this pause is accepted and ignored, and it never appears on the stream.

The client has two real choices. It can change the session's `budget`, typically by raising it, or remove the budget, and the session resumes. The budget's amount is in cents, so "500" is $5. Otherwise the client treats the session as done and breaks out of its stream loop. The watchdog should read the stop reason first and route `budget_reached` sessions to whoever decides on spending.